**Q: I've heard the Common Room plugin deliberately doesn't retry failed enrollments on its own, because people could get enrolled twice. Is that the reason?**

Yes, that is the reason given. The plugin's contact-actions skill, which enrolls contacts in sequences, adds them to call lists and exports them to a CRM, tells Claude never to retry a run automatically. A repeat starts a new run and can enroll contacts twice. Instead, the skill has Claude offer to rerun only the failed contacts, on two conditions: the cause of the failure has been fixed, and the seller agrees to the rerun.